**Q: I'm fairly new to Zoom apps. I have an IM directory group, and now I want my app to put people in it, take someone out, and see who's in it. What permissions do I ask for?**

Those permissions are granular OAuth scopes, strings tied to individual Zoom API endpoints. According to the granular scopes reference in the Zoom plugin from Anthropic's knowledge-work-plugins repository, adding IM directory group members uses `contact_group:write:member`, deleting a member uses `contact_group:delete:member`, and listing members uses `contact_group:read:list_members`. Each one carries an `:admin` or `:master` suffix. The `:admin` forms look like this:

```
contact_group:write:member:admin
contact_group:delete:member:admin
contact_group:read:list_members:admin
```

The `:master` forms replace the last segment, as in `contact_group:write:member:master`.